**`Thinking can't be turned off` in Claude Code**

`Thinking can't be turned off` is the text that Claude Code shows on the session thinking toggle (`Option+T` on macOS, `Alt+T` on Windows and Linux) and on the thinking row of `/config` when the current model has no off switch for extended thinking, the reasoning Claude emits before responding. It appears for Opus 5.5 and later, Sonnet 5.5 and later, Haiku 5.5, and the Fable models. On those models, the effort level is what you set to change how much they think.